`#[derive(serde::Deserialize, schemars::JsonSchema)]` is the attribute that the Anthropic Rust SDK's examples put on types handed to `Tool::for_type::<T>()` for tool inputs and to `parse::<T>()` for structured outputs. One `cargo add` command brings in the crates and features that these Claude API patterns use. The SDK is in beta.

```rust
// cargo add anthropic schemars serde --features anthropic/schemars,serde/derive
#[derive(serde::Deserialize, schemars::JsonSchema)]
struct GetWeather {
    /// The city to look up
    city: String,
}
```